In a team chat at a music festival company, someone pastes an application ID and writes, "I think this is the one Anthropic uses." The team is wiring its own Azure key to the Claude-powered lineup scheduler, and the engineer wonders whether to trust the pasted value and how much the application could reach.

For customer-managed encryption keys (CMEK) with Azure Key Vault, Anthropic reaches the key through one multitenant application:

- **Name:** `anthropic-cmek-client-us`
- **Client ID:** `8635ae1a-3e5d-44e8-a4ed-e0f614466f87`

Only this name and client ID should be used, never ones sent by email or chat, so the engineer should ignore the chat message and work from the values above.

As for reach, the application requests no Microsoft Graph permissions. The role that the engineer assigns lets it read the key's metadata and use the key to wrap and unwrap other keys.